**How to take a customer off Enterprise Frontier Safeguards and keep their user profile**

This procedure is for a platform on the Claude API that is ending Enterprise Frontier Safeguards (EFS) for a customer who won't be served with zero data retention (ZDR).

1. **Look for refusals before rerouting.** Check how customers without EFS can be served. Once the customer's approval ends, the workspace without EFS can refuse their requests too.
2. **Ask bucket holders.** A customer who holds their own storage bucket should be asked before their traffic moves.
3. **Reroute the requests.** Send them through the workspace without EFS, and continue to include the customer's user profile ID. (A customer headed for ZDR would instead use the workspace for ZDR traffic, unless the rules for stopping ZDR apply.)
4. **Clear the eligibility mark.** In the Claude Console, open the customer's user profile and turn off **EFS eligible**. To do it through the API, send the request that removes the mark for ZDR, which is identical for EFS. Do this only after step 3.
5. **Confirm the result.** Retrieve the user profile and read `programs.efs`, which usually empties within seconds.

The field name and its empty value depend on the SDK language:

| Language | Difference from `programs.efs` / `null` |
|---|---|
| Python, Rust | Empty value is `None` |
| Ruby | Empty value is `nil` |
| Java | Empty value is `Optional.empty()` |
| C#, Go | Field is `Programs.Efs` |

A value that is still present after 10 minutes means that some features might still be in effect. Contact your Anthropic account team in that case.